# Decision guide: which Agent SDK hook event fits the job?

The Claude Agent SDK fires callbacks, called hooks, at defined moments while an agent runs. Start from what you want your application to do, then pick the event that fires at that moment.

**You want to add information to what the user typed.** Choose `UserPromptSubmit`. It fires when a prompt is sent, and its common use is injecting additional context into prompts.

**You want to inspect what a tool produced, or react to it.** Choose `PostToolUse`. Since it fires after a tool returns, it suits auditing outputs and triggering side effects.

**You run parallel tasks through subagents and need to follow them.** Choose the pair `SubagentStart` and `SubagentStop`. They fire when a subagent spawns and when it completes, and they are commonly used to track parallel task results and aggregate them.

**You want the whole conversation kept before it is condensed.** Choose `PreCompact`. Compaction replaces older messages with a summary, and this hook fires before that happens, so it is the place to archive the full transcript.

**You want a last check once the work is over.** Choose `Stop`. It fires when the agent finishes, and typical uses are validating the result and saving session state.

The language of your application does not restrict any of these choices. The Python SDK and the TypeScript SDK both support `UserPromptSubmit`, `PostToolUse`, `SubagentStart`, `SubagentStop`, `PreCompact` and `Stop`, as well as `PreToolUse`. The difference appears beyond that list: TypeScript includes additional hook events that Python does not yet support, so check availability before you depend on another event in a Python project.